To find the template that shapes a protocol's sections, Anthropic's clinical-trial-protocol skill (anthropics/healthcare on GitHub) looks up a path in `waypoints/intervention_metadata.json`. That path points either to `assets/[name].md` or to a user-provided location, and the field holding it is `protocol_template`. For logging and debugging, and for nothing else, a second field notes where the template came from, with the value `"directory"` or `"user_provided"`. That second field is `template_source`.